A developer at a furniture retailer wants each session of her catalog agent to open with written instructions and a product photo together, the way a person would brief a copywriter.

She is using deployments in the Claude API's beta Managed Agents. In the `initial_events` of Create Deployment (`POST /v1/deployments`), an event of type `user.message` sends a user message to the session. Its `content` is an array of blocks, so one message can mix several kinds:

```json
{
  "type": "user.message",
  "content": [
    {"type": "text", "text": "Write a listing for this chair."},
    {"type": "image", "source": {"type": "file", "file_id": "YOUR_FILE_ID"}}
  ]
}
```

Four block types are accepted: `text`, `image`, `document` and `redacted`. The last one differs from the rest. A `redacted` block is a placeholder for content withheld by Anthropic model policy, and its only field is `type`.